`session.status_terminated` and `session.status_idle` are the two events a Claude Managed Agents client watches for once it has sent `user.interrupt`. Termination always ends the drain loop. An idle event ends it only when its `stop_reason.type` is something other than `requires_action`, the value that means the agent is waiting on the client. In TypeScript (beta API), with `stream` as the session's open event stream:

```ts
for await (const event of stream) {
  if (event.type === 'session.status_terminated') break
  if (
    event.type === 'session.status_idle' &&
    event.stop_reason.type !== 'requires_action'
  ) break
}
```